A developer is adding a writing helper to a real-estate listing app. Agents type a few notes about a property and expect a good description back while they wait. The job is routine, but the text must read well and the response cannot drag.

Claude Sonnet 5.6 is the Claude Platform model for everyday tasks like this one, and it offers the best combination of speed and intelligence. Input costs $2 per MTok (million tokens) and output costs $10 per MTok, half the rates of Claude Opus 5.6. The model ID is `claude-sonnet-5-6`. With the TypeScript SDK, the Messages API call looks like this:

```typescript
import Anthropic from "@anthropic-ai/sdk";

const client = new Anthropic();
const message = await client.messages.create({
  model: "claude-sonnet-5-6",
  max_tokens: 1024,
  messages: [{ role: "user", content: "Describe a sunny two-bedroom flat with a balcony" }]
});
console.log(message.content);
```